**Picking up yesterday's conversation on hotel Wi-Fi**

Sofia, a consultant who builds internal dashboards, had followed a session from her phone yesterday. At her hotel she reopened the conversation with `claude --continue` and got:

```text
Couldn't reconnect to your Remote Control session. Retry, or start a fresh session without --resume.
```

Remote Control connects a local Claude Code session to claude.ai/code or the Claude mobile app. Resuming a conversation with `claude --resume` or `claude --continue` makes Claude Code reconnect to the Remote Control session recorded in that conversation. This message means the attempt failed for a reason that may be temporary, such as a network interruption or a server error. Claude Code therefore can't confirm whether the remote session still exists; the message doesn't say that it's gone. Sofia's local session keeps running without Remote Control, and `/remote-control` retries the connection.